# Worked example: one session, two repositories, one `checkout` hook

A team operates a Claude Code self-hosted environment (public beta, Team and Enterprise plans) on Claude Code v2.1.330 or later. The runner's `checkout` lifecycle hook, which replaces the built-in clone for each repository, begins with an access test:

```bash
your-access-check || { echo "Request access first" >&2; exit 108; }
```

A session lists `acme/api`, which it pushes results to, followed by `Acme/API`, which it only reads.

**Folders.** The last part of `CLAUDE_RUNNER_CHECKOUT_PATH` follows the pattern `<repo-owner>-<repo>`. The first repository lands in `acme-api`. The second differs only in case and still can't share that folder, so it gets `Acme-API-2`.

**Case 1: the access test fails.** Status `108` refuses the session, and other runners don't try it. The failure reads `A script of this self-hosted environment refused the session`. The user also sees the tail of stderr, here `Request access first`, which is why no secret may be written there. If a repository were added mid-session, it would skip the hook until the session resumes.

**Case 2: access passes, but cloning `Acme/API` exits 1.** The repository is read-only, so the runner skips it, posts a `Skipped` step, and continues with `acme/api`. The step mentions the checkout hook, so the operator searches the runner's log for `[runner:warn] checkout hook failed` to read the failure detail.

**After the session.** The team assumes nothing about `acme-api` remaining on disk. The runner may remove the checkout path, move it, or leave it once the session is over.